**Q: I only have one tool, so can I hand its dict straight to `messages.create`? I'm following Anthropic's customer support agent guide in Python.**

A: Wrap it in a list, as the guide does. Its single tool, `get_quote`, sits inside a Python list called `TOOLS`, and each entry carries a `name`, a `description` and an `input_schema`. The list lives in `config.py` next to the model name. Here it is with the schema left out:

```python
MODEL = "claude-opus-5-6"

TOOLS = [
    {
        "name": "get_quote",
        "description": "Calculate the insurance quote based on user input. Returned value is per month premium.",
        "input_schema": {...},  # schema omitted here
    }
]
```

The `ChatBot` class imports both constants and passes the list as the `tools` argument:

```python
self.anthropic.messages.create(
    model=MODEL,
    system=IDENTITY,
    max_tokens=max_tokens,
    messages=messages,
    tools=TOOLS,
)
```